# Design note: Claude Code settings for scripted and Agent SDK runs

This note records three settings decisions for a nightly job that drives Claude Code with `-p` and for a service built on the Agent SDK.

**Cache lifetime.** Turns from `-p` and from the Agent SDK count as the main conversation, just as interactive turns do, and so do the helpers that Claude Code runs inline with them. The key that picks how long the prompt cache holds them is therefore `promptCacheTtl`, which takes `"5m"` (five minutes) or `"1h"` (one hour). It works in User, Project, Local, or Managed settings and needs Claude Code v2.1.242 or later. We commit a value to the project file and keep the ranking in mind for individual runs: `FORCE_PROMPT_CACHING_5M` beats everything, `CLAUDE_CODE_PROMPT_CACHE_TTL` comes next, the settings key is third, and `ENABLE_PROMPT_CACHING_1H` is last. A single run can thus override the committed value with either of the first two, but not with the last.

**Flagged requests.** When a safety classifier flags a request, `switchModelsOnFlag` determines the outcome. The value `false` pauses an interactive session for a choice between switching models and editing the prompt, but a `-p` run cannot show that dialog, so the request ends as an error. We set `true`, which switches to the fallback model and continues.

```json
{
  "promptCacheTtl": "5m",
  "switchModelsOnFlag": true
}
```

**Ultracode.** With ultracode on, Claude plans a workflow for each substantive task, provided dynamic workflows are enabled and the model supports `xhigh` effort. We leave the key out of this file. The service can supply it instead, because an Agent SDK `apply_flag_settings` control request accepts `ultracode`.